# Questions about running the computer toolset safely

These answers concern `computer_toolset_20260801`, the beta toolset in the Anthropic TypeScript SDK that lets a model control a desktop through a driver you write. `confirm` is its option for approving or refusing each call before it runs.

**Can several sessions share one desktop VM?**
Give every session a separate container or VM. Keep credentials and host mounts out of it, and allow egress only to hosts that the task requires.

**Is it fine to run my agent process inside that VM?**
No. The API key, the toolset and the model loop belong outside the isolated desktop.

**My `confirm` only asks about key presses and approves other clicks automatically. Is that enough?**
It depends on what is installed. What `confirm` receives is the tool and its input, and the on-screen effect of a click is hidden from it. Where an application can send, pay or delete, a person should approve clicks also.

**Why is typing treated as consequential?**
The result depends on which window has focus. When that window is a terminal, a run dialog or a launcher, the typed text runs as a command, so typing should be gated with `confirm`.

**May my code act on text read from the desktop?**
Only after checking it. Consider the screen untrusted, which covers window titles and clipboard text along with the visible contents. Unchecked values must never be executed, saved as trusted data, or forwarded.